A payroll vendor's MCP server can ask users to open a browser link when they add it to their own Claude Code configuration. Kofi, who maintains it, notices that the same server reached as a claude.ai connector isn't offered that option.

The cause is the elicitation capability, which Claude Code declares on connecting to tell a server how it may ask the user for input mid-task. Kofi's server uses protocol revision 2025-11-25. On that revision and older ones, Claude Code v2.1.287 or later declares both form and URL mode to stdio, `sse`, `http`, and `ws` servers in a user's MCP configuration. On its other earlier-revision connections, such as to claude.ai connectors, it declares the bare form:

```text
elicitation: {}
```

That permits form mode only, meaning a dialog with server-defined fields. URL mode, which opens a link, isn't available there. Connections on revision 2026-07-28 get both modes.